**Claude Enterprise in AWS Marketplace**

Claude Enterprise in AWS Marketplace is the Claude Apps option among the three ways Anthropic offers Claude on AWS; the other two are API options. It consists of what Anthropic describes as secure products for employees, everywhere their teams work. Billing goes through AWS Marketplace. Anthropic summarizes it as "A feature-rich way to put Claude in every employee's hands, billed through AWS."